Before building an internal dashboard, the two developers of a school-timetabling tool listed what they wanted from it: read what the agent said during a run, see which tools it leaned on, check what the run cost, and send each other a pointer to the exact step that went wrong.

That list is already covered for Claude Managed Agents (beta) by the Console session viewer, which needs no code. For a session, meaning one run of a persisted agent, it shows the transcript, per-tool stats, cost and threads.

The pointer to one step is a deep link that carries the event's ID as a query parameter:

```
?event={event_id}
```

If the timetabling backend logs event IDs as the session streams them, a bug report can link straight to the event where two classes were placed in the same room.